# Timeline: Who Acts When During a Claude Async Tool Call (Python SDK)

This trace follows a custom `run_tests` tool that takes 4 minutes, using async tools on the Claude API with `claude-opus-5-6`. The application runs its own loop. Here `run_tests_tool` is the custom tool's definition and `messages` is the history.

```python
client = anthropic.Anthropic()

response = client.messages.create(
    model="claude-opus-5-6",
    max_tokens=1024,
    tools=[
        run_tests_tool,
        {"type": "wait_20261101", "name": "wait", "max_wait_seconds": 600},
    ],
    messages=messages,
)
```

The second entry is the wait tool, which lets Claude wait for a result. Its optional `max_wait_seconds` gives the longest duration of one wait as an integer from `1` to `86400` seconds. The API tells Claude the value, and the application enforces it.

**Start, request 1.** The application sends the task. Claude calls `run_tests` (`toolu_01`).

**Immediately after, request 2.** The application starts the job and replies with a running result:

```python
{
    "type": "tool_result",
    "tool_use_id": "toolu_01",
    "content": "Started job 12. The tests are still running.",
    "status": "running",
}
```

Claude says that the tests are running and calls `wait` (`toolu_02`) with `"input": {}`.

**The 4-minute gap.** The application leaves `toolu_02` unanswered while the tests run.

**Tests finished, request 3.** One `user` message carries two blocks: the answer to `wait`, and the late result for `run_tests`, which is final and needs no `status`.

```python
{
    "role": "user",
    "content": [
        {"type": "tool_result", "tool_use_id": "toolu_02", "content": "A result arrived."},
        {
            "type": "tool_result",
            "tool_use_id": "toolu_01",
            "content": "227 passed, 1 failed: test_login",
        },
    ],
}
```

Claude then reports which test failed.